**Dusted off a side project that uses Claude 2.1, and every single call errors. Temporary outage?**

This isn't an outage, and waiting won't fix it. Anthropic retired Claude 2.1 on July 21, 2025, together with Claude 2.0 and Claude Sonnet 3. All requests to these three models return an error. Swapping Claude 2.1 for Claude 2.0 or Claude Sonnet 3 won't help either, because they were retired on the same date. To get the project running again, change its Claude API requests to use a model that hasn't been retired.